**Q: Claude says it finished writing my mod. How can I tell that Claude Code really loaded it, and how would I switch it off?**

Both are done in the same place. At the Claude Code prompt, run:

```text
/plugin
```

Then press Tab until the **Installed** tab is selected. A mod that loaded is listed on that tab, and you can turn it off there. The command is `/plugin` because a mod is a Claude Code plugin, one with a JavaScript or TypeScript entry file whose functions are called when events happen. Creating mods requires Claude Code v2.1.287 or later.